`output_config.effort` on Claude Opus 5 determines the volume of thinking, and changing it does not reliably make the visible response shorter. Length is something to request in the prompt. This Python example states the wanted length in the user message:

```python
import anthropic

client = anthropic.Anthropic()

response = client.messages.create(
    model="claude-opus-5",
    max_tokens=4096,
    messages=[
        {"role": "user", "content": "Explain database indexes in two sentences."}
    ],
    output_config={"effort": "medium"},
)
```